**Q: Claude Code says `/tmp/claude-501` "is not a directory" and refuses to use it. It's a symlink. Should I follow it and delete whatever it points to?**

No. Remove the symlink that the error names, not its target, then start Claude Code again. On macOS and Linux, Claude Code runs safety checks on anything already at its private temp directory path, and it refuses an entry that isn't a directory because it may be a symlink planted by an attacker. The message begins:

```text
Temp directory /tmp/claude-501 is not a directory (may be an attacker-planted symlink). Refusing to use it.
```

Claude Code exits with code 1 in this case. Alternatively, leave the refused path alone and set `CLAUDE_CODE_TMPDIR` to a directory you control.